The server that runs a shop's overnight jobs sits in a different time zone from the shop, and the platform engineer worries that an early-morning summary will treat the wrong date as today. He also needs to control which merchant and which operator the run acts as.

In Anthropic's commerce-agents repository, the unattended digest script `run_morning_digest.py` takes its session from three environment variables:

- `MERCHANT_ID` has the default `acme-retail`, the mock example merchant.
- `MERCHANT_OPERATOR` has the default `scheduled-digest`.
- `MERCHANT_TIMEZONE` has no default value; when it is unset, the machine's local date counts as today.

The last rule explains his concern. If he leaves `MERCHANT_TIMEZONE` unset, the server's own calendar decides the date, so he sets it in the job's environment along with the other two variables.